A cosmetics retailer's developer subscribed her alert tool to one event type, expecting it to fire on any edit to the shared Claude package for the store teams' Slack. It caught a reworded instruction but missed a newly allowed domain.

For a Claude Tag Bundle, the Activity Feed splits changes across event families. `ccr_agent_proxy_profile_updated` covers the Bundle's instructions, repositories and plugins. Credentials have `ccr_agent_proxy_credential_` events, while `ccr_agent_proxy_rule_` events cover domain entries and the hosts and paths that get a credential.

To watch the whole Bundle, she takes all three families and filters on `profile_id`, which holds the Bundle's `id`. Some replaced secrets are an exception and do not hold it there. The events cover claude.ai and the Claude Tag API (beta, Claude Enterprise organizations only) while the Compliance API is on.